Reading her agent's session output, data engineer Amara sees that every record lookup hands back a long array of floating-point numbers beside the few fields that matter for the review. The array is the stored embedding that vector search uses.

In Claude Managed Agents, the host-side handler of a custom tool decides what the agent receives, so the trimming belongs there. The Claude Cookbook's MongoDB fraud review agent does it in two ways in Python. Its `get_transaction` handler uses a drop list, and its `hybrid_search_similar_frauds` handler uses a keep list for each precedent:

```python
# get_transaction
{k: v for k, v in doc.items() if k not in ("embedding", "_id")}

# hybrid_search_similar_frauds
keep = ("transaction_id", "text", "amount", "sender", "recipient", "decision", "score")
{k: candidate[k] for k in keep if k in candidate}
```

The case under review keeps every field except `embedding` and `_id`, while a precedent is cut down to at most those seven.